The Definely plugin in the Claude marketplace has two tools named for cross-references, the places where one part of a contract points to another:

```
find_where_this_section_is_referenced
find_cross_references_in_this_section
```

Going by their names, the first concerns where a given section is referred to, and the second concerns the cross-references that a given section contains. Both are among the 20 tools on Definely's listing.